Anthropic.Aws is the AWS provider in the Anthropic C# SDK, spelled with a capital A followed by lowercase w and s. It is not another name for Anthropic.Bedrock: the anthropics/anthropic-sdk-csharp workspace contains both, with Anthropic.Bedrock as the Bedrock provider and Anthropic.Aws as the AWS provider. Each of the two packages maintains its own changelog with its own release notes and version history.